**Q: Isn't telling Claude "you are a CFO" just theater? I doubt it changes a financial analysis.**

It was documented as making a difference. In the Claude Cookbook guide "Retrieval augmented generation" (July 2, 2024, from the Claude 3 era), one evaluation question covered role-based prompting, which means assigning Claude a role through the system prompt. The reference answer and the answer generated by Claude 3 Haiku agreed on the effect, and the judge, Claude 3.5 Sonnet, marked the generated answer correct. Given a role such as CFO, Claude produced financial analysis that was more detailed, insightful, structured and actionable than when it had no specific role. The place to assign the role is the system prompt.